`include_unset` is an optional boolean query parameter, default false, on the Claude Compliance API's beta endpoint `GET /v1/compliance/organizations/{org_uuid}/user_preferences`. Set to true, it lists every current member and gives `null` for each value a member has not set. Left at its default, the list includes only members who have set at least one of the two values, "Instructions for Claude" or Cowork "Global instructions".

```bash
curl "https://api.anthropic.com/v1/compliance/organizations/$ORG_UUID/user_preferences?include_unset=true" \
    -H 'anthropic-version: 2026-10-21' \
    -H "Authorization: Bearer $ANTHROPIC_COMPLIANCE_API_KEY"
```